**Why "no default retention period" does not mean a scheduled run is permanent**

Remote session transcripts in the Claude Compliance API, such as those from Cowork in the cloud, have no default retention period. A developer might conclude that such a transcript can be fetched whenever it is wanted. For sessions started by a scheduled task, that conclusion fails, because their lifetime is tied to the task.

Consider a user in a Claude Enterprise organization (the session endpoints serve no other kind, and coverage of some products is in beta) who creates a Cowork scheduled task in the unified Claude experience. The task runs in the cloud, and the remote session list, the Compliance API's listing of cloud sessions, returns those runs. A caller holding a Compliance Access Key with the `read:compliance_user_data` scope can retrieve the transcripts.

Later the user decides the task is no longer useful and deletes it. The deletion reaches further than the task: the sessions that its runs started are deleted as well. From then on the remote session endpoints do not return those sessions, and the Compliance API provides no recovery path for them.

Timing is the hard part. The user can take this step at any moment, so no date can be calculated in advance as the last chance to retrieve a transcript. A single export planned for some later day may find the sessions already gone.

The remedy is a recurring export. Decide which scheduled run transcripts you must keep, and pull them through the Compliance API on a regular schedule while the task still exists.